**I keep my domains at Porkbun and I'm new to Claude plugins. Roughly what ground does the Porkbun one cover?**

The Porkbun plugin for Claude covers eight areas, all through the official Porkbun API. An assistant can use it to register and manage domains, DNS, DNSSEC, SSL, email forwarding, the Porkbun marketplace, static hosting and webhooks. That range goes past buying a name: it takes in the records that belong to a domain, its SSL, and services such as forwarded email and a hosted static site. The plugin is the official Porkbun MCP server, listed in the Claude marketplace, and it presents the Porkbun v3 API to an AI agent as native tools.